Beta status applies to transcript retrieval for five products: Claude Tag, Claude in Chrome, Claude Science, the new projects experience, and Claude's Google Docs, Sheets and Slides add-ins. A Claude Enterprise team that wants stable coverage has it for three others, namely Claude for Microsoft 365, Claude Code, and Cowork whether it runs on a user's machine or in the cloud. These statuses describe the session endpoints of the Compliance API.